# Code review: a Claude Sonnet 5.5 harness that rewrites history

The change under review calls Claude Sonnet 5.5 on the Claude API with the thinking configuration below. It also sends `block_binding` to get `"drop_block"` handling, rewrites old turns, and permits a server-side fallback to Claude Sonnet 5.

```json
{"thinking": {"type": "between_tools"}}
```

**Blocking: remove `block_binding`.** On Claude Sonnet 5.5, `"between_tools"` replaces `"disabled"` as a thinking type, and it rejects `block_binding`. The combination returns a 400, so `drop_block` cannot be used in this mode.

**Blocking: handle the rewrites yourself.** Claude Sonnet 5.5 verifies that the conversation before each replayed `thinking` block is unchanged. This prefix check is the same one that Claude Opus 5.5 and Claude Fable 5.1 run. In general, an edit yields a 400 when `prefix_mismatch_behavior` is `"error"`, a `prefix_binding_mismatch` drop under `"drop_block"`, and a `thinking_mismatch_allowed` entry when the field is unset. With `"between_tools"`, two fixes remain: only ever append to the history, or remove the thinking blocks starting at the edited turn and continuing to the end.

**Suggestion: keep the preserved-thinking beta header.** On a request that gets no error, the header by itself lists failing blocks as `thinking_mismatch_allowed`. Logging those entries shows which rewrites still need attention.

**Note: the fallback loses reasoning without an error.** Claude Sonnet 5 does not read Claude Sonnet 5.5's blocks, so they are dropped as `model_binding_mismatch` and the response is a 200. The only other models that read them are Claude Opus 5.5, Claude Fable 5.2, Claude Mythos 5.2, Claude Opus 5.6 and Claude Sonnet 5.6, on every platform offering both models. The drop applies to that call alone, the omitted tokens are not billed, and the stored `messages` still contain the blocks.